**Q: I'm an Enterprise admin. How do people get Claude in Chrome, can I restrict which sites it touches, and what can't it do?**

Users install Claude in Chrome from the Chrome Web Store. On Enterprise plans, admins can manage it in Organization Settings and limit it to approved domains, and Anthropic provides an admin setup guide. Anthropic listed some limits when the product became generally available on August 26, 2026. Claude in Chrome did not yet run on other Chromium browsers or on mobile. The Claude desktop app was also still needed for working with files on the computer or with other applications.